OpenTelemetry tracing on the Claude Platform, once Anthropic made it generally available, let users do three things that the announcement lists. They can trace requests to the Message Batches API. They can follow tool use into their MCP servers, where MCP stands for Model Context Protocol. And they can track token usage and errors by end user.